**Finding errors and dangerous assumptions with an uninvolved agent**

Mistakes and risky assumptions in a piece of work are more likely to be spotted by an agent that had no hand in building it. Claude Code applies this idea by letting Claude launch a fresh subagent, a second agent that approaches the code or work product from a new perspective. Its distance from the construction process is the reason it is useful as a checker. Claude Code offers this as a built-in step known as adversarial review.